**Whose job is it to halt a batch of browser actions?**

*I figured the SDK notices a failure and refuses the later calls automatically. True even in my own loop?*

In a loop written without the tool runner, the job is yours. Claude's browser use tool supports batch actions, meaning several calls in one turn, and it requires you to stop at the first call that fails. With the beta browser toolset in the Anthropic Python or TypeScript SDK, your loop has to track the failure and enforce the rule.

Stopping applies to execution only. Suppose a turn holds `navigate`, `left_click` and `screenshot`, and `navigate` fails. The click and the screenshot never run, yet each still gets an error `tool_result` carrying its `toolset_name` and the text `Not executed: an earlier action in this turn failed.`